Playwright support in a Claude Managed Agents (beta) cloud sandbox, the isolated Linux container that Anthropic runs for a `cloud` environment, covers two languages and one browser. The browser automation library is present for Python and for Node.js, and it drives Chromium. Neither Firefox nor WebKit is installed. An agent should keep the Playwright packages that come with the sandbox: a separately installed Playwright version would search for a browser build that is not present in the container.